**Reinserted turns that trigger an error on the next request**

Copying an assistant turn unchanged to a spot behind a compaction summary can lead to a 400 error from the Claude API. The risk arises with threshold compaction (beta) on models with preserved thinking: the turn's reasoning was produced against the full conversation, and the prefix check fails after a summary has replaced that conversation. The fix in Python is to leave out blocks of type `thinking` and `redacted_thinking` when reinserting the turn.

```python
cleaned_turn = {
    **message,
    "content": [
        block for block in message["content"]
        if block.type not in ("thinking", "redacted_thinking")
    ],
}
```